A cooking instructor was too busy at the stove during last night's live class to follow what viewers were typing. This morning he wants to see which questions he missed, and he would also like a complete copy of the conversation to keep with his lesson notes.

Both needs are covered by the Restream plugin for Claude. Its marketplace listing says users can "read viewer chat messages and download the full chat history from past broadcasts."

Two tools in the plugin relate to this:

```
list_event_chat_messages
get_event_chat_history_download_url
```

The first lists an event's chat messages, which suits his review of missed questions. The second gets a download URL for the chat history, which suits the copy he wants to file. Since his class has ended, it counts as a past broadcast.